A code review bot has run on Claude Sonnet 4.6 with its client set to `region="us-east5"`. The developer wants Claude Sonnet 5.6 and assumes that editing the model string is the whole upgrade.

On Claude Models on Google Cloud (Google managed), the region value has to change as well. `"us-east5"` selects a regional endpoint, which sends requests only to the named region, and regional endpoints serve Claude Sonnet 4.6 and earlier models only. Newer models need a global endpoint (`"global"`, any region with available capacity) or a multi-region endpoint (`"us"` or `"eu"`, any region in the United States or the European Union).

To keep requests in the United States, the developer picks `"us"` in the Python SDK:

```python
from anthropic import AnthropicVertex

client = AnthropicVertex(project_id="MY_PROJECT_ID", region="us")
message = client.messages.create(
    model="claude-sonnet-5-6",
    max_tokens=1024,
    messages=[{"role": "user", "content": "List common bugs in retry loops."}],
)
```